The grant application that Owen's nonprofit fills in each year is one very long web page, and the submit button sits far below the visible area. He is scripting an agent for it and would rather not guess how many wheel turns reach the bottom.

The Claude Messages API browser toolset has a `scroll_to` action that scrolls an element into view. Its `target` is a `BrowserRefTarget`, an element reference taken from an earlier `read_page` or `find` result. An optional `tab_id` chooses the tab and defaults to the active tab when omitted.

```json
{
  "target": { "type": "ref", "ref": "ref_7" }
}
```

This differs from the `scroll` action, whose target must be a coordinate and which moves by scroll-wheel notches. For Owen, the button's reference is enough, provided it came from the same tab and has not gone stale through navigation or a major re-render.